Running `cat` on a token file shows the developer of a bakery's wholesale-order parser nothing readable, and she needs to know who issued the token and how long it lasts.

The file holds a JWT-SVID from Idira Secure Workload Access, kept current by spiffe-helper and exchanged for Claude API access through Workload Identity Federation. One `jq` command prints the four values that matter:

```bash
jq -rR 'split(".")[1] | gsub("-";"+") | gsub("_";"/") | @base64d | fromjson | {iss, sub, aud, lifetime: (.exp - .iat)}' "$ANTHROPIC_IDENTITY_TOKEN_FILE"
```

The output has the issuer (`iss`), the subject or SPIFFE ID (`sub`), the audience (`aud`) and the lifetime. She runs it where the workload runs: through `kubectl exec` in the application container on Kubernetes, or as the workload's user on a VM or bare-metal host. The token is a live credential, so a web-based decoder is not an option.